`match_subject_prefix` and `workspace_id_required` are deny reasons that appear on entries in the Claude Console's authentication history for Workload Identity Federation, the feature that exchanges an identity provider's JWT for an Anthropic token. The first means that the JWT's `sub` claim did not satisfy the federation rule's `subject_prefix` matcher. The second means that the rule spans multiple workspaces and the request named none. Neither label appears in the HTTP response, which is an opaque `401` reading `Authentication failed`.